When schema-constrained JSON arrives from one Claude model in smaller pieces than from another, the model version can explain it. Later models deliver larger pieces, while the earlier group (version 5.5 or lower, like Claude Fable 5.2, together with Claude Mythos Preview) delivers smaller ones. This piece size is one of the response differences of structured outputs streaming on Claude 5.5 and earlier models.